**Q: What settings does a headless Zoom Video SDK bot on Linux pass in when it joins a session?**

They go in a `ZoomVideoSDKSessionContext`, the structure handed to `joinSession`. In the Linux bot example from the partner-built Zoom plugin (anthropics/knowledge-work-plugins), the context carries a session name, a user name and a JWT token. Audio is connected and unmuted, while local video is off. For headless operation, the example also assigns a virtual audio speaker before joining; `VirtualSpeaker` here is your own class for receiving audio.

```cpp
ZoomVideoSDKSessionContext ctx;
ctx.sessionName = "my-session";
ctx.userName = "Linux Bot";
ctx.token = "jwt-token";
ctx.audioOption.connect = true;
ctx.audioOption.mute = false;
ctx.videoOption.localVideoOn = false;

// For headless
ctx.virtualAudioSpeaker = new VirtualSpeaker();

IZoomVideoSDKSession* session = sdk->joinSession(ctx);
```